**A newsroom agent's login check fails before any work starts**

To avoid stopping halfway through a story, a newsroom's fact-checking agent first tests that its saved sign-in to an archive tool is still good. The sign-in is an `mcp_oauth` vault credential in Claude Managed Agents (beta, header `managed-agents-2026-04-01`), and the test calls the Claude API's credential validation from a `limited` cloud sandbox. Every run returns 400.

This call is restricted there today; it does not wait for the staged rollout that begins on December 14, 2026. A key from the session's organization gets 400. A key owned by another organization can get 400 or 403, so switching keys won't make the check work, and the status code alone won't show which kind of key was used.

The newsroom can keep its pre-flight check by validating the credential from code that runs outside the sandbox.